Fixing restored records in a Kubernetes deployment of self-hosted Claude Managed Agents requires reaching the server at `http://127.0.0.1:8400`, and that takes two terminals. The second terminal is where the client is pointed at the server and where you repeat changes and manage environment keys. The first stays occupied by a command that must keep running. With `$server` set to the server Deployment's name, that command is a port forward in the `cma-server` namespace:

```bash
kubectl -n cma-server port-forward --address 127.0.0.1 svc/$server 8400:8400
```